Until now, Grace pasted her garden club website password straight into the conversation whenever Claude needed it, and it stayed there in the chat.

Claude's saved logins (beta, rolling out gradually on Pro, Max, and Ultra plans in the US) route it differently. The password is delivered to the website's sign-in page and stays out of the chat. It's filled in only on the exact site Grace saved it for, never on another one. Password fields are hidden from Claude as well.

That hiding has a limit: if the website itself displays the password on a page, Claude may see it. Signing in also opens up the account, since Claude can then see and use whatever the garden club site shows, such as Grace's plant sale sign-ups.